A technical writer who produced the manual for a shared typeface project wonders whether the license counts him as a contributor, since he drew none of the letters. The SIL Open Font License 1.1 answers with a broad definition. In the text that Anthropic reproduces in the THIRD_PARTY_NOTICES.md file of anthropics/skills, "Author" refers to "any designer, engineer, programmer, technical writer or other person who contributed to the Font Software." Font Software is the set of files released under the license, and it may include documentation. The definition matters in condition 4 of the license, which says that Authors' names shall not be used to promote, endorse or advertise a Modified Version, except to acknowledge their contributions or with their explicit written permission.